Claude Code, Anthropic's coding tool, is available through two kinds of account. One route is a Claude plan: Pro, Max, Ultra, Team, or Enterprise. The other route is a Claude Console account. In both cases the setup is the same in outline: the user downloads Claude Code and then signs in, entering Claude credentials when on a plan or Console credentials when using a Console account.